Priya runs her storefront's development server on a different port each day. To avoid approving the command every time, she wrote a Claude Code allow rule, a permission entry that lets a matching Bash command run without a prompt, with a wildcard for the port:

```
Bash(PORT=* npm run dev)
```

After updating, she sees a warning as Claude Code starts. It is deliberate: Claude Code 2.1.323 (November 12, 2026) added a start-up warning for Bash allow rules that have a `*` in a variable's value, and the release gave this very rule as its example.

The trigger is the `*` in the value of `PORT`. Priya opens her permission rules, finds the Bash allow rules that put a `*` in a variable's value, and rewrites them without it.